Sorting add-in sessions by app depends on the part after the slash. In the Compliance API's local session results for Claude Enterprise organizations, Google's apps (beta coverage) appear as `office_agents/google_docs`, `office_agents/google_sheets` and `office_agents/google_slides`, while Claude for Microsoft 365, on desktop or web, appears as `office_agents/word`, `office_agents/excel`, `office_agents/outlook` and `office_agents/powerpoint`. With no suffix, `office_agents` cannot be assigned to an app, or even to Microsoft rather than Google, since both sets of add-ins can produce it. All of these are values of `product_surface`.